**Q: We use `spawnClaudeCodeProcess` to run Claude Code inside a container. Which directory does a prewarmed process sit in before it's claimed, and does the container change anything?**

With the TypeScript Agent SDK's alpha `prewarm()` (v0.3.282 or later), a spare, meaning a Claude Code process not yet bound to a session, waits by default in a private temporary directory under your Claude Code config directory. If you set `options.cwd` in the `prewarm()` call, it waits there instead.

Your setup does matter. The default temporary directory is created on your own machine, so when `spawnClaudeCodeProcess` runs Claude Code in a container or on another machine, give `prewarm()` an `options.cwd` that exists in that place:

```typescript
import { prewarm } from "@anthropic-ai/claude-agent-sdk";

const spare = await prewarm({
  options: { cwd: "/path/inside/container" }, // alongside your spawnClaudeCodeProcess option
});
```